To learn which Claude Code CLI version will run a session's turns before any turn has started, a TypeScript Agent SDK app can look at its initialization data rather than the `SDKSystemMessage` init message, since both hold the identical value. This works from Agent SDK v0.3.296, the release that bundles Claude Code v2.1.296. An app that supplies its own binary through `pathToClaudeCodeExecutable` and sees `undefined` should switch to a v2.1.296 or later binary. The value sits on the `initializationResult()` response as `claude_code_version`.

```typescript
function cliVersion(init: SDKControlInitializeResponse): string | undefined {
  return init.claude_code_version;
}
```